# Annotated intake form: request for a customer-held EFS bucket

An organization on Claude Platform can register an Amazon S3 or Google Cloud Storage bucket that its customer holds for Enterprise Frontier Safeguards (EFS). This form collects what must be in hand first. Other platforms start from EFS availability instead.

**Part A: about us**

| Field | Acceptable answer |
|---|---|
| Operator's role | Organization Admin |
| Organization access to EFS checked? | Yes |
| Access to customer-managed keys checked? | Yes if we will register the customer's key; otherwise not needed |
| Anthropic account team consulted? | Yes, during the beta |

The last row matters because attaching a customer's bucket can affect whether Transcripts and Safety Cases arrive in our organization's buckets, our own bucket among them. During the beta, the conversation with the account team comes before attaching the bucket and before registering the customer's key.

**Part B: about the customer**

| Field | Acceptable answer |
|---|---|
| Customer onboarded by us? | Yes |
| User profile approved by Anthropic? | Yes |

A profile still awaiting approval doesn't meet the requirement.

**Part C: bucket details, supplied by the customer**

| Field | Amazon S3 | Google Cloud Storage |
|---|---|---|
| Bucket name | A new name | A new name |
| Region | Required | Required |
| Cloud identifier | AWS account ID | Project number and project ID, both |

The region field should stay blank until the customer has received the right material. An S3 customer gets the supported AWS regions and the check for an AWS organization policy that blocks Anthropic. A Cloud Storage customer gets the supported Cloud Storage regions and the organization policies to check.